**Why narrow patches are the wrong fix for a skill**

An Agent Skill will meet far more prompts in real use than the test cases in its eval set. A change tailored to one failing example may repair that case and leave the deeper cause in place for other requests. When eval results or reviewer comments expose a problem, look for the underlying issue and correct it broadly. When asking an LLM to suggest edits to the skill's `SKILL.md`, state this as an explicit guideline: generalize from feedback.